**`signal.NotifyContext` in a Go sandbox entrypoint**

`signal.NotifyContext(ctx, os.Interrupt, syscall.SIGTERM)` produces the context that a Go per-session entrypoint hands to the worker in self-hosted Claude Managed Agents (beta). The Go SDK worker installs no signal handlers, so this context is how an interrupt or SIGTERM becomes cancellation, and a cancelled worker still uploads changed memory files. The entrypoint builds the worker with `Workdir` set and calls `HandleItem` with empty options, since IDs and the per-session secret fall back to `ANTHROPIC_*` environment variables.

```go
ctx, stop := signal.NotifyContext(ctx, os.Interrupt, syscall.SIGTERM)
defer stop()

environments.NewEnvironmentWorker(client, environments.EnvironmentWorkerOptions{Workdir: "/workspace"}).HandleItem(ctx, environments.HandleItemOptions{})
```